# Worked example: giving only the engineering channels GitLab access in Claude Tag

Priya administers Claude Tag at her company. Her engineers want Claude to check pipeline status, manage issues, read repository contents, and review and comment on merge requests. The GitLab connector offers these through the GitLab API in any channel where it applies. Priya already has a personal access token for Claude's GitLab account, and she wants GitLab in the engineering channels only.

The usual route is **Organization settings > Claude Tag** at https://claude.ai/admin-settings/claude-tag. There she would select the **Claude's connectors** tab under **Claude's access**, click **Add**, search for and select **GitLab**, paste the token into **Claude's personal access token**, and click **Connect**.

This is the company's first GitLab token, so saving it from that tab would switch GitLab on in every workspace and channel right away. A later token would behave differently and stay off everywhere until she chose its places under **Assign access** on GitLab's page.

Priya has three ways to narrow the reach:

- Add GitLab from a bundle's page under **What's in it**, so that it applies only to the channels the bundle covers.
- Connect it from the page of one workspace or one channel.
- Add it from the tab, then restrict it on GitLab's page to some channels.

A bundle already covers her engineering channels, so she adds GitLab from that bundle's page.

Her organization's plugin library happens to include a GitLab plugin, and she adds it where GitLab applies. The plugin tells Claude how to call the GitLab API and brings ready-made workflows. The connector would have worked without it.